CodeRabbit, the code review platform powered by Claude, builds shared team context by keeping persistent records. The records cover three things: decisions, conventions and the intent of past pull requests (PRs). Its Claude Marketplace listing says that these records keep every engineer and agent aligned across sessions and codebases.